A budgeting app's test suite edits old messages, resends Claude's earlier reasoning, and expects a complaint. The developer has to pick the model that the suite runs on, and the choice decides whether the test means anything.

Claude Fable 5.1, model ID `claude-fable-5-1`, is the first model that checks sent-back thinking blocks against the conversation that produced them. This comparison is the prefix check, part of preserved thinking.

```python
MODEL = "claude-fable-5-1"
```

Reuse that constant for every call: the conversation, the compaction request and the follow-up. Mixing models can hide a problem, because a model that can't read a thinking block drops it with no error.

To turn a failed check into a 400, set `thinking.block_binding.prefix_mismatch_behavior` to `"error"`. That needs the `thinking-binding-controls-2026-08-01` beta header, in addition to `compact-2026-09-04` when compacting. Compaction with preserved thinking is in beta on the Claude API.